**`delete_session()` (Claude Agent SDK, Python)**

`delete_session(session_id, directory=...)` removes a session's transcript file. It is a hard delete, so a soft delete is usually the safer default in user-facing UIs. A soft delete leaves the file in place, marks the session with a tag such as `"__hidden"` through `tag_session()`, and filters that tag out of the list view. Session management functions require `claude-agent-sdk` v0.1.51 or newer.

```python
from claude_agent_sdk import delete_session, tag_session

delete_session(old_id, directory=DEMO_DIR)              # hard delete
tag_session(other_id, "__hidden", directory=DEMO_DIR)   # soft delete
```

`old_id` and `other_id` are session IDs in the project directory `DEMO_DIR`.